Fallback on Claude Platform lets another model take over a request that Claude refused, and it exists in two forms. The server-side form is governed by `fallbacks`, a field of the Claude API request. The client-side form is carried out by middleware in the Claude SDKs. Each form has its own reference material: rules for the `fallbacks` field on one side, and the middleware's names, options and retry rules on the other.